**`MAX_CONCURRENT` versus `MAX_TOTAL_SUBTASKS`: width and length**

`MAX_CONCURRENT` (10 in the Python version) sets the thread pool size, and therefore how many subagents work simultaneously, in Anthropic's orchestration mode example for the Claude API with `claude-opus-5-6`. The PHP port is sequential and ignores it. `MAX_TOTAL_SUBTASKS` is a separate limit on how many prompts the model may queue in a single call to the custom Workflow fan-out tool. The list is sliced at that limit, the leftovers never run, and the tool result opens with a note counting them and suggesting a follow-up call.

```python
subtasks = all_subtasks[:MAX_TOTAL_SUBTASKS]
dropped = len(all_subtasks) - len(subtasks)

with concurrent.futures.ThreadPoolExecutor(max_workers=MAX_CONCURRENT) as pool:
    results = list(pool.map(run_one, subtasks))
```